**Q: One eval run per config should be enough to pick a winner for my Claude API agent. Same settings, same score, no?**

No. Agent loops are nondeterministic, so an identical configuration can get a different pass rate and miss different cases on each run. In the saved run of the Claude Cookbook's "Cost Optimization on the Claude API" (August 9, 2026), Haiku scored 7/10 and then 4/10 on the same ten-claim eval. Sonnet at low effort missed CLM-010 in one trial, then CLM-008 and CLM-009 in the other.

For a production workload, the guide gives a stopping rule rather than a fixed trial count: keep running trials to shrink your error bars until adjacent configurations stop trading places between runs.